**Briefing: what to expect when your eval is hard for current Claude models**

You are migrating a Claude app and searching for a cheaper cell, a model tier paired with an effort level, that still clears a pre-registered quality floor. Begin with the entry cell: the highest cost-plausible new-generation tier at low effort. This single bounded probe separates ordinary workloads from frontier-hard ones, and so settles whether upgrading is a lever on cost or on quality. A replay of one measured frontier-hard migration suggests what follows a fail.

**Expect a thin pass.** The entry cell missed the floor. Medium effort on that tier passed, one point over and within run-to-run noise. Run such a cell again before making it the incumbent, because a lucky pass sets the cost ceiling and can prune the true winner.

**Expect a short look at the mid tier.** The next probe is the mid tier at low effort, which the original program never fired. A fail there leads to its medium cell, which in the original program undercut the incumbent's cost yet failed badly. The search stops there.

**Expect to skip a cell.** The mid tier at high effort is pruned unrun. The original program paid for that run and learned it cost more than the incumbent.

**Expect a qualified verdict.** The winner failed the stability clause of its pre-registered confirm runs. The honest summary was "cost cut firm, mean quality comparable within noise, noisier than baseline".

Your own eval may behave differently, so measure its noise before starting.